`running` is a session status in Claude Managed Agents (beta) during which `sessions.update()` cannot change the agent configuration. The session has to be `idle` for its tools or MCP servers to be replaced, so a running session must be interrupted before the update. Async tools add a caveat. With them, `running` can mean that the agent is doing nothing except waiting for a call, and interrupting the session at that point ends that work.